**`limit` and `page` on the per-user token usage report**

`limit` controls the number of rows per page on `GET /v1/organizations/analytics/user_usage_report`, the legacy Claude API per-user token report for Claude Enterprise plans. It ranges from 1 to 1000 and defaults to 20. What it bounds is (actor × time bucket × dimension) rows, where the actor is the user. Once `group_by[]` or `bucket_width` is present, a single user can occupy several rows of one page. `page` is an opaque cursor, filled with the `next_page` value from the previous response.

```
GET /v1/organizations/analytics/user_usage_report?starting_at=2026-03-01T00:00:00Z&limit=100&page=<next_page value>
```